# A note to a new administrator: why our bucket is still there

Hi Priya,

You asked why the Amazon S3 bucket and its IAM roles still exist, even though no workspace has used them since last week. The bucket was our customer-owned storage for Enterprise Frontier Safeguards (EFS, in beta), and leaving through the Admin API has four steps in a fixed order:

1. Detach the bucket from each workspace.
2. Keep the bucket while it drains.
3. Delete its External Storage.
4. Remove Anthropic's access.

We finished step 1. The last detach moved the bucket's status to `draining`, and it won't leave that status however long we wait. Only two actions change it: attaching the bucket again, or deleting its External Storage.

That delete doesn't touch our bucket. The External Storage is Anthropic's record of the bucket, with an ID that starts with `estrg_`. With the Python SDK, the call looks like this:

```python
client = anthropic.Anthropic()

deleted = client.beta.organization.external_storage.delete(
    "estrg_01SDCCSbTxrXDpWc1phhtcfK"
)

print(f"id: {deleted.id}")
```

A bucket in `pending_configuration` or `available` has its record deleted at once. Ours is `draining`, so the first call will return a 400 error with `external_storage_in_use`. If you ever get a 503 error on it, nothing changed, and you should try again later.

Please leave the bucket and the roles alone until the delete finishes. Should it turn out that we can't delete the External Storage at all, we talk to our Anthropic account team before we remove Anthropic's access.

Thanks,
Daniel